Yuki works on a furniture retailer's storefront, which lives in a large repository with many packages. She wants a wishlist prototype that reuses the existing product tiles and isn't sure Claude will know which pieces she means by "the usual cards".

Two habits help Claude Design here, whether she uses a design system (colors, type and components kept in Claude) or works from Claude Code in the repository.

First, she names components in the prompt. Phrases such as "use the ProductCard component" or "follow the same layout as the settings page" tell Claude which ones to use. Second, she points Claude at the interface code: in a large repository, she says which package or folder holds the components.

```text
Prototype a wishlist page. Use the ProductCard component. Our components are in the packages/ui folder.
```